The `headline` argument that the `tres-request-skill-update` skill passes to the TRES MCP tool `save_ai_conversation_feedback` is a concise summary of at most 80 characters. In this skill from the TRES Finance plugin for Claude Code, the headline is prefixed with a label for the feedback category, chosen from these seven:

```
[Bug]  [Feature]  [Improvement]  [New Skill]  [MCP Issue]  [Praise]  [Feedback]
```